A recipe and meal-planning service keeps everything its agent knows about a household in one ever-growing text blob, now about 300KB. The developer wants to move that knowledge into Claude Managed Agents (beta) so it persists between sessions, and asks what shape it should take.

Persistent knowledge goes in a memory store, and the unit inside a store is a memory: an individual text document of at most 100KB. The 300KB blob is over that limit and has to be split into several memories, for example one for favorite dishes, one for pantry staples and one for past menus.

Each memory is located at a `path` and identified by a `mem_...` ID. The developer picks the path when creating a document with `POST /v1/memory_stores/{memory_store_id}/memories`, and uses the ID later to read, update or delete it. These calls use `anthropic-beta: agent-memory-2026-07-22`.